**`invalid_grant`: code exchange and refresh**

`invalid_grant` can answer either grant at the Claude Platform OAuth (beta) token endpoint, `https://auth.claude.com/v1/oauth/token`. For a code exchange, it has these causes:

* The code expired or was already used.
* The person who approved has signed out.
* The `redirect_uri` or the PKCE `code_verifier` doesn't match the code, which also uses the code up.
* The customer approved again with the same scopes while their connection has a refresh token.

A refresh request can receive `invalid_grant` as well.